Researchers on Daniel's team ask Claude to look at a different set of websites every week, and he has been extending a long list of hostnames by hand. If he wants no host left out, a single entry replaces the list. A Bundle Domain is the network rule of a Claude Tag Bundle, and an allow rule whose `match.hosts` is `["*"]` covers every host. He sends it to Create Bundle Domain in the beta Claude API:

```json
{
  "action": {"type": "allow"},
  "match": {"hosts": ["*"]}
}
```

The lone asterisk comes with two restrictions. It has to be the only entry, so Daniel cannot send `["*", "example.com"]`. It also works only for allowing: a rule with `{"type": "block"}` cannot use `*`, which means a block has to name hostnames or `*.` domains such as `*.example.com`.